Before connecting her schema index to Claude, an HR analyst wants to see whether a plain-English question actually surfaces the right columns.

The Claude Cookbook's Text to SQL guide (September 23, 2024) runs this check with the `search` method of its Python `VectorDB` class, which holds one VoyageAI `voyage-2` embedding per database column. Every result contains a `similarity` score and the column's `metadata` (table, column, type), ordered from most to least similar. The defaults are `k=5` and `similarity_threshold=0.3`.

```python
vectordb = VectorDB()
test_query = "What is the average salary of employees in each department?"
results = vectordb.search(test_query)
for result in results:
    print(f"Similarity: {result['similarity']}, Metadata: {result['metadata']}")
```

On the guide's test database of `employees` and `departments` tables, the top matches were `employees.salary` (about 0.73), `employees.department_id` (about 0.73) and `departments.name` (about 0.68).